One kind of key works with the Claude Tag API: an Enterprise Admin API key that belongs to the whole organization, which you request from your primary owner. The API is in beta and open only to Claude Enterprise organizations. A request made with some other kind of key is refused with status `403` and the text "this API takes a scoped API key that is bound at the organization level". That refusal carries the error code `organization_level_scoped_api_key_required`.